**The single Respond in channels switch in Claude Tag**

**Respond in channels** is a single switch that Claude Tag's **Slack** page can have in place of per-channel switches. With that layout, the reply "Claude is disabled in this channel" has two possible causes: **Respond in channels** is off, or the channel's workspace is switched off on its own. To resolve it, select the **Slack** row on the **Channels** tab in Claude Tag admin settings and check that **Respond in channels** is on. A mention in the channel gets a reply if the fix worked.